**The Claude Console wants an issuer URL for our Idira SWA trust domain. Where do I get it?**

Ask the Idira Secrets Manager API for the Secure Workload Access (SWA) trust domain. In this request, `acme` stands for your tenant subdomain, `prod.example.com` for your trust domain name, and `TOKEN` holds a Secrets Manager access token:

```bash
curl -sS "https://acme.secretsmgr.cyberark.cloud/api/swa/trust-domains/prod.example.com" \
  -H "Authorization: Token token=\"$TOKEN\"" \
  -H "Accept: application/x.secretsmgr.v2+json"
```

Look for `jwt.discovery_endpoints.oidc_discovery_url` in the response. That value is the discovery URL, so it needs one edit: strip the trailing `/.well-known/openid-configuration`. What remains is the issuer URL that you register for Workload Identity Federation with the Claude API.